**"It feels slow to start answering"**

Developers in Yusuf's office complain about long waits before Claude Code shows anything. He timed a few requests with a stopwatch, which couldn't separate a slow start from a retried call.

Claude Code tracing (beta) puts three timings on the `claude_code.llm_request` span, which records one API request:

- `duration_ms` is the wall-clock duration, including retries.
- `ttft_ms` runs from request start until the first event of the API's response stream arrives. That event comes before the first token.
- `first_content_ms` runs from request start to the first content block of the successful attempt. It requires Claude Code v2.1.268 or later and is absent on requests that fell back to the non-streaming path.

Since the complaint concerns waiting for content, Yusuf charts `first_content_ms` beside the other two and excludes spans that lack it from the average.